**What does a filled-in request body for a Claude user profile look like?**

I'd like to attach our internal customer ID and plan tier.

**Answer:** A user profile lets Anthropic tell one end customer's Claude API requests apart from other traffic. The `POST /v1/user_profiles` body can carry an `external_user_details` object describing the customer and a `metadata` object:

```json
{
  "external_user_details": {
    "entity_type": "individual",
    "country": "ES",
    "reference_id": "user-4821",
    "onboarded_at": "2026-03-15T10:00:00Z",
    "account_status": "active",
    "email_hash": "8fac453d04351152e705c17d1ce2a0f079400e2a0edf662e97d803427fd608c9"
  },
  "metadata": {
    "plan": "pro"
  }
}
```

Here the identifier `user-4821` sits in `reference_id`, and the plan tier goes under `metadata`. All of these fields are optional. The response is the user profile with its `uprof_` ID, just as it would be for an empty `{}` body.